A public library's assistant searches the catalog through the developer's own function. Some searches return an empty string, others throw when the catalog is down, and the developer has been logging both cases without replying.

A custom tool call in Claude Managed Agents waits for an answer, so every outcome needs a `user.custom_tool_result` event that names the call in `custom_tool_use_id`. This Python pattern, for a session created with `async_tools={"type": "enabled"}`, sends "(no output)" in place of empty text. On an exception it sends the tool's name and the error with `is_error` set to True. The agent reads that text. `run_custom_tool` stands for the catalog search.

```python
try:
    text, is_error = run_custom_tool(call) or "(no output)", False
except Exception as error:
    text, is_error = f"{call.name} failed: {error}", True
reply = {
    "type": "user.custom_tool_result",
    "custom_tool_use_id": call.id,
    "content": [{"type": "text", "text": text}],
    "is_error": is_error,
}
client.with_options(max_retries=100).beta.sessions.events.send(session.id, events=[reply])
```